Marcus builds dashboards for a game studio. He already charts token spend from the engineers' Claude Code sessions, and now a teammate has shipped a build-triage agent on the Claude Agent SDK. Marcus was about to capture sample output from the agent and work out its field names by hand.

That effort is unnecessary. The Agent SDK runs the same Claude Code CLI as a child process, and that CLI is what produces and exports the OpenTelemetry data. As a result, the SDK emits the same data as Claude Code. The metric names, event names, and attributes are the ones listed in the Claude Code Monitoring reference, so Marcus can look them up there when he writes queries for the agent.

For the data to flow, the agent needs `CLAUDE_CODE_ENABLE_TELEMETRY=1` and at least one exporter, such as `OTEL_METRICS_EXPORTER=otlp`.